Data residency, the Claude Platform feature that includes the `inference_geo` control for where inference runs, covers different APIs on different platforms. For Claude Models on Google Cloud (Anthropic managed), it is listed for the Messages API alone. The Claude API and Claude Platform on AWS each list it for two products, the Messages API and Managed Agents. All of these apply to select models.